**I'd like to give Claude a bigger job with lots of steps. How does delegation work in Claude Cowork, in broad strokes?**

Delegating multi-step work in Claude Cowork has four parts. You set up workspaces, you give Claude context, you run task loops, and you use plugins. In Cowork, plugins serve research, documents, and browser tasks.

All four support the same pattern of working: you brief Claude, step away, and return to results that are ready for review. The Claude Academy course "Introduction to Claude Cowork" covers these four parts, and a 4-minute tutorial, "Delegating your first task in Claude Cowork," is a shorter way in.